Before attaching tab information to a result in the Claude API's browser use tool (`browser_toolset_20260801`), check three things. Does the result answer a browser member call, as opposed to a call to some other tool? Is it free of `is_error: true`? Is this the only tab report in that `tool_result`? All three answers must be yes for the result to carry a `browser_state` content block. Absence has a meaning too: leaving the block out is how you express that there is no tab state to report.